Risk detection is a feature of self-hosted Claude Managed Agents. It works by running checks, and each check reviews agent sessions. The feature carries a usage cost because every review is a model call: risk detection sends the review to Claude Haiku 5.5 through the inference provider that your server uses, and that provider charges you for it. The first check covers sessions from the last 28 days, and daily checks follow after that.